Claude's GitHub App can be blocked by a GitHub organization in a Claude Tag Bundle, for example with an IP allowlist. The result can be a `503` that doesn't clear on repository requests to the Claude Tag API (beta, Claude Enterprise organizations only). Stop retrying and check that no GitHub organization in the Bundle has such a block. The other known cause of a lasting `503` on additions is data storage outside the US. Contact support if neither applies.